A recipe-planning app has run on `claude-sonnet-5-5` for months, and its lead developer has just noticed the model labelled "legacy." She wants to know whether the meal suggestions will stop working next week.

They will not. Claude Sonnet 5.5 has the lifecycle status Active (legacy), which means it is still available to call. It was released on September 28, 2026, and its retirement will come not sooner than September 28, 2027, so her existing requests can continue while she plans.

The legacy label signals that a newer Sonnet exists. Claude Sonnet 5.6 is the current Sonnet model, and Anthropic recommends that users of Claude Sonnet 5.5 consider migrating to it. Anthropic publishes a migration guide covering what changes when moving from Claude Sonnet 5.5 to Claude Sonnet 5.6, which gives her a starting point for scheduling the switch.